**Q: What does getting ready for a client meeting look like with Claude for Financial Advisors? An example would help.**

The Claude for Financial Advisors plugin gathers the client record, open items, portfolio and plan snapshot from your connected systems into one prep document. Anthropic says you can read it in 10 minutes. The company's example prompt uses the `/pre-meeting` command:

```
/pre-meeting the Ostrelbys, Q3 check-in, tomorrow at 10am. Pull their record and open tasks from Wealthbox, performance from Addepar and the plan snapshot from MoneyGuide.
```

Here Wealthbox supplies the record and open tasks, Addepar supplies performance, and MoneyGuide supplies the snapshot of the financial plan.